Hannah is rewriting the backend of her nonprofit's website over several weeks and wants every Claude chat about it to know the `api` folder. She has a private Claude project, one she hasn't shared, which is required for adding GitHub content.

The GitHub integration puts those files into the project's knowledge, the background documents its chats share:

1. Open the project and select **+** in the project knowledge section.
2. Select **GitHub**. If her GitHub account isn't connected to Claude yet, this sends her to GitHub to sign in first.
3. Search her accessible repositories or paste the repository URL.
4. In the file browser, select the files and folders Claude should read.
5. Select **Add files**.

The chosen content now sits in the project's knowledge.